**Question:** How can I measure what a long prompt alone costs me in time on the Claude API, without generation or caching skewing it?

**Answer:** Ask for a one-token reply to a prompt that has never been sent, with no caching. The Claude Cookbook does this in Python by setting `max_tokens=1` and putting a unique tag at the start of the system prompt:

```python
system = f"(length {time.time_ns()})\n\n{MEMO_SYSTEM}\n\n=== PAID CLAIMS ===\n{paid}"
request = single_request(QUESTION, Config(model, "low"), system=system, max_tokens=1)
```

`single_request` and `Config` are the cookbook's helpers, and `paid` is claims-ledger text that sets the length. The measured seconds then go to reading the prompt, plus a fixed overhead. Each prompt runs three times and the fastest is kept, which leaves out moments when the service was busy.